**`token_endpoint_auth` and its sibling keys (Claude Managed Agents vaults, Ruby)**

`token_endpoint_auth` is one of five keys inside `refresh`, the hash nested in the `auth` of an `mcp_oauth` credential. Such credentials live in a vault, where the beta Claude Managed Agents API keeps MCP server auth. `token_endpoint_auth` is itself a hash, with `type: "client_secret_post"` and a `client_secret`. Beside it sit `token_endpoint`, `client_id`, `scope` and `refresh_token`. The Ruby values below are for Slack.

```ruby
refresh: {
  token_endpoint: "https://slack.com/api/oauth.v2.access",
  client_id: "1234567890.0987654321",
  scope: "channels:read chat:write",
  refresh_token: "xoxe-1-...",
  token_endpoint_auth: {
    type: "client_secret_post",
    client_secret: "abc123..."
  }
}
```